A deployment step that raises a Claude workspace's requests per minute and immediately lists that workspace's rate limits may find the change missing from the list. The listing can lag behind an update made a moment earlier. To confirm what was just set or cleared, the step can inspect the entry returned by the update itself: in the Rate Limits API, part of the Admin API, the response to `POST /v1/organizations/workspaces/{workspace_id}/rate_limits/{rate_limit_id}` includes the request's changes even then.